**Spending on reruns only where the choice is open**

After one pass over the sample, `low` may trail clearly while `medium` and `high` sit two tasks and a few cents apart. A single Claude API run cannot separate that close pair. Running those two `output_config.effort` settings again can, and `low` need not be included. The extra spend should be stated and weighed before starting. These targeted reruns of an effort sweep are called repeat trials.